**Asking a question about a PDF and getting citations back**

Asking Claude how Earth's atmosphere and oceans formed, with an answer tied to a PDF, takes one user message holding both the file and the question. In Python, the PDF is read as binary data, wrapped in a `document` part that enables citations, and followed by a `text` part. The calls to `add_user_message` and `chat` come from the lesson that shows this pattern, the citations lesson of Claude Academy's course on Claude with Amazon Bedrock.

```python
with open("./earth.pdf", "rb") as f:
    file_bytes = f.read()

messages = []

add_user_message(
    messages,
    [
        {
            "document": {
                "format": "pdf",
                "name": "earth",
                "source": {"bytes": file_bytes},
                "citations": {"enabled": True}
            }
        },
        {"text": "How were Earth's atmosphere and oceans formed?"},
    ]
)

response = chat(messages)
```